A colleague pasted a long string into a chat and told Priya, a QA tester at a telehealth startup, that it was the login token for their Windows Zoom app. The message wrapped across lines, and she suspects part of it was lost in copying.

She can check its shape by eye. The Windows authentication guide in the Zoom plugin (Anthropic's knowledge-work-plugins repository) describes a valid Zoom Meeting SDK JWT, or JSON Web Token, by three traits. It is 200-500 characters long, it starts with `eyJ`, and it contains two periods (`.`) that separate three parts. The guide's shortened example looks like this:

```
eyJhbGciOiJIUzI1NiIsInR5cCI6IkpXVCJ9.eyJhcHBLZXk...
```

If Priya's string has only one period, begins with other characters, or falls short of 200 characters, it does not match that description. The guide lists a malformed token among the causes of `AUTHRET_JWTTOKENWRONG` (code 3).